Stacking prior-art references is not enough to chart obviousness under §103; the motivation to combine them has to be documented under *KSR Int'l Co. v. Teleflex Inc.*, alongside a primary reference and at least one secondary reference. The chart should also carry flags for reasonable expectation of success, for market or design-need motivation, for any explicit teaching, suggestion or motivation, and for secondary considerations. These are the instructions that Claude receives in the invalidity step of `/claim-chart`, a litigation-legal skill in Anthropic's claude-for-legal repository.